**Review comments on a smoke test for an updated Managed Agents agent (Java)**

The pull request adds a check that runs after an agent update in Claude Managed Agents, through the Java SDK's `client.beta()` namespace. It logs the version, messages a test session and prints the reply. The submitted code, with `updateParams` and `messageParams` built earlier:

```java
client.beta().agents().update(agent.id(), updateParams);
System.out.println("New version: " + agent.version());

client.beta().sessions().events().send(session.id(), messageParams);
var stream = client.beta().sessions().events().streamStreaming(session.id());
```

**Comment 1: the return value is discarded.** `update(...)` returns the updated agent object. Assign it to `updatedAgent` and log `updatedAgent.version()`, which is the new version. The old `agent` variable gives the version from before the update.

**Comment 2: the send happens too early.** The session's SSE (server-sent events) stream delivers only what occurs after it opens. Whatever happens between `send` and `streamStreaming` never arrives on this stream. Please go stream-first: open it, and only then send.

**Comment 3: the imports are missing.** A user message is an event, and both classes needed to build it, `EventSendParams` and `BetaManagedAgentsUserMessageEventParams`, come from `com.anthropic.models.beta.sessions.events`.

Suggested revision:

```java
import com.anthropic.models.beta.sessions.events.BetaManagedAgentsUserMessageEventParams;
import com.anthropic.models.beta.sessions.events.EventSendParams;

var updatedAgent = client.beta().agents().update(agent.id(), updateParams);
System.out.println("New version: " + updatedAgent.version());

try (var stream = client.beta().sessions().events().streamStreaming(session.id())) {
    client.beta().sessions().events().send(session.id(), EventSendParams.builder()
        .addEvent(BetaManagedAgentsUserMessageEventParams.builder()
            .addTextContent("Review the auth module")
            .build())
        .build());

    for (var event : stream) {
        if (event.isAgentMessage()) {
            event.asAgentMessage().content().forEach(block -> block.text().ifPresent(textBlock -> System.out.print(textBlock.text())));
        }
    }
}
```

Looping over the stream directly requires Java SDK 3.3.0 or later. If the agent uses the `auto` permission policy, the loop also needs a branch that answers tool calls paused for approval, and an unattended test should answer `deny`.